A participant who misses part of a Zoom meeting can ask "Was my name mentioned?" or "What were the key points just discussed?" and catch up on what happened. The questions go to Zoom AI Companion, Zoom's AI assistant, through the feature that Anthropic's case study on Zoom lists as In-Meeting Questions. The study presents it as a help against the distraction and tiredness that often come with consecutive meetings.